**Briefing: Unified Claude and customer-managed encryption keys**

**The announcement.** An entry in the Claude changelog on claude.com, headed "Unified Claude now works with your own encryption keys," announced support for customer-managed encryption keys in Unified Claude. Its central statement is one sentence long: "Unified Claude now works with customer-managed encryption keys (CMEK)."

**The term.** CMEK is the abbreviation for customer-managed encryption keys. The entry's headline gives the plain-language version of the same idea, "your own encryption keys," meaning keys that belong to the organization using Claude.

**Who is covered.** The change is addressed to a defined group, which the entry describes as "eligible organizations that have set up customer-managed encryption keys (CMEK)." That description contains two conditions. The organization has to be eligible, and it has to have CMEK set up already.

**The caveat.** Working with CMEK does not mean that every feature behaves as it otherwise would. Some features are off under CMEK, and some are changed. The changelog entry does not name them itself. It refers readers to a separate page, titled "What CMEK covers on Claude Enterprise," which lists the features that are off or changed.